A director of engineering distrusts public leaderboards. She wants to know which coding tool will need the least hand-holding on her team's everyday tickets, and how another company measured that.

HubSpot tested on its own work. As its Claude case study reports, the team ran internal benchmarks using a battery of engineering tasks drawn from real HubSpot work, and found that Claude consistently required the least human intervention to reach finished solutions. Francesco Signoretti, Engineering Lead on HubSpot's Developer Experience AI team, said of Claude Code: "It did a superior job compared to some of the other tools we were developing or trying when it comes to solving real problems that HubSpotters were tasked with on a day-to-day basis." The finding is HubSpot's own, based on HubSpot's tasks.